**I'm sorting out our proxy logs for a Claude Desktop on 3P rollout. Which connections simply go wherever the app itself is pointed?**

Those follow the app proxy, meaning the proxy from `egressProxyUrl` or `egressProxyPacUrl` in managed configuration if either is set (Claude Desktop 1.44121.1 or later), and the OS proxy settings otherwise. The app proxy carries:

- the app window, in-app sign-in, the connection test, and the model list
- Web Fetch in the Claude tab
- remote managed MCP servers
- the sandbox download from `downloads.claude.ai`
- telemetry and crash reports to Anthropic, if those are enabled

Web Fetch in the Claude tab and remote managed MCP servers belong here because the app makes those connections, not the Claude Code engine that runs sessions.